Token Weather, a Claude Code mod that shows a context-window forecast above the prompt, can be installed from the local marketplace in the `claude-code/mods` folder of the anthropics/claude-code-playground repository. From inside that folder, the first command adds it as a marketplace and the second installs the plugin with user scope:

```bash
claude plugin marketplace add ./
claude plugin install token-weather@claude-code-playground-mods --scope user
```

Claude Code 2.1.287 or later is required.